# Five mistaken assumptions about customer buckets in Enterprise Frontier Safeguards

Each claim below is wrong for an organization on Claude Platform whose customer holds their own bucket with Enterprise Frontier Safeguards (EFS).

**"We create the bucket and hand it over."** The customer creates the Amazon S3 or Google Cloud Storage bucket and any key. Your part is to register the bucket and then link a workspace to the customer.

**"The credential from onboarding works for everything."** The Admin API calls for this setup are the ones for customer-owned storage, and they take the credential that authenticates Amazon S3 or Cloud Storage requests. The onboarding credential is the wrong one.

**"If the Console has no customer checkbox, we can continue without it."** On the Data retention page, with **Organization** selected, **Connect storage** under **Storage destinations** opens a dialog box. There you select **Use this storage destination exclusively for one of your customers** and the customer's user profile. When the checkbox is missing, cancel and register through the Admin API. The profile can't be added later, and without it other customers' data can end up in the bucket.

**"A Google Cloud customer follows all the setup steps."** They perform only the Google Cloud steps, using the Terraform file and the two `terraform` commands that you take from the Console. Those commands carry their user profile ID. You handle the remaining steps, and they report failures to you.

**"We can activate as soon as we've registered."** With the Admin API, activation waits until the customer confirms that they ran the setup. Google Cloud Storage adds 10 minutes for the grants to take effect. After that, you activate the bucket as you would your own.

While EFS is in beta, speak with your Anthropic account team before attaching a customer's bucket.